**Briefing: Slack messages from the gap-surfacer skill**

Gap-surfacer, a skill in the regulatory-legal plugin of Anthropic's claude-for-legal repository, contacts the owners of policy gaps by Slack direct message. Each message is subject to per-send confirmation: Claude previews it and waits for the user's explicit yes.

*Assignment notices.* Headed "New compliance gap assigned to you", these identify the gap by ID with a one-sentence requirement, name and link the regulation, state the policy affected (or "new policy needed"), give the regulation's effective date as the due date, and direct the owner to `/regulatory-legal:gaps` for the whole tracker.

*Compliance reminders.* For an "open" or "in-progress" gap of type `partial`, `full`, `new-policy` or `none` that falls due within 30 days, the subject is "⏰ Reminder: compliance gap due in [N] days".

*Comment reminders.* A `comment-decision` item, where the team is deciding whether to file a comment on a proposed rule, gets "💬 Comment-decision deadline in [N] days" once the deadline is within 21 days. The skill describes this timing as tighter because drafting windows are shorter.

Both reminder checks run during the status report and the scheduled agent, and both are skipped if a reminder was sent in the last 7 days. The tracker stores reminder timestamps so that owners are not nagged repeatedly.

Batching does not remove the confirmation step. Showing the user a preview such as "you're about to send 12 DMs" and waiting for a yes satisfies the rule; firing the batch silently does not.